To allow drawing and highlighting with Zoom's Cobrowse SDK, a developer turns on the annotation settings at the point where the SDK is initialized. This guidance comes from the Zoom plugin for Claude, a partner-built plugin in Anthropic's anthropics/knowledge-work-plugins repository on GitHub. Within that plugin, the cobrowse-sdk skill states it in a short example page titled Annotation Tools, which also refers to the official Features and API documentation.